A document-processing service charges most clients' Claude usage to their own Claude organizations. Two cases don't fit: one client pays for Claude through a cloud marketplace, and a nightly job uses Message Batches. The developer tried marking everything as client-paid.

Linked billing, a beta feature on the Claude API, can't charge a customer in either case. Organizations billed through a cloud marketplace (AWS, Google Cloud, or Azure) can't be billed this way, and Message Batches is an endpoint that can't bill a customer. The same holds for Claude Managed Agents.

To serve requests for an ineligible organization, or requests to an endpoint that can't bill a customer, the developer sends them as requests that the service pays for. Leaving the `billing_policy` field out of the body makes the developer the payer.